Claude Science, Anthropic's agentic research app, is installed wherever the scientist's data lives: a laptop, a lab Linux box, an HPC (high-performance computing) login node or a cloud VM. Data, compute environments and agents stay on that machine. The app runs as a daemon, or background process, with a browser interface, and when the daemon is running remotely the scientist connects to it from a laptop browser over an SSH tunnel.